**Why not delete old reminders from Claude Sonnet 5.5 requests?**

The prompt cache and preserved thinking are the two things a harness protects by resending past reminders to Claude Sonnet 5.5. It can seem tidy to remove a message like "say in a few words what you're doing" once the model has responded to it. Leave it where it was placed instead, in all subsequent requests. The rule covers each progress-update reminder, the one-turn note a harness sends during long silences as a turn-scoped system message (beta).